**Which RemoteTrigger actions need trigger_id and which need body?**

*I'm validating `RemoteTriggerInput` values in a TypeScript Agent SDK app. The type marks everything except `action` optional. What's the real requirement per action?*

`RemoteTrigger` manages Claude Code's cloud scheduled tasks, and its input has this shape:

```typescript
type RemoteTriggerInput = {
  action:
    | "list"
    | "get"
    | "create"
    | "update"
    | "run"
    | "create_webhook_trigger"
    | "list_runs"
    | "get_run_log";
  trigger_id?: string;
  session_id?: string;
  cursor?: string;
  body?: {
    [k: string]: unknown;
  };
};
```

Four actions require `trigger_id`: `get`, `update`, `run` and `list_runs`. Three require `body`: `create`, `update` and `create_webhook_trigger`. That makes `update` the one action on both lists. For `run`, a `body` is accepted but optional.

Version floors apply too: `create_webhook_trigger` needs Claude Code v2.1.225 or later, while `list_runs` and `get_run_log` need v2.1.227 or later.